**My PHP script calls `Bedrock\Client::withCredentials` today. We're switching to bearer tokens, so what replaces that call?**

Use `Bedrock\Client::withApiKey`. In Anthropic's PHP SDK, it creates a client for Amazon Bedrock's `bedrock-runtime` endpoint from two arguments: the bearer token, which stands in for AWS credentials, and the region. You still send requests with `$client->messages->create(...)`.

```php
<?php

use Anthropic\Bedrock;

$client = Bedrock\Client::withApiKey('your-bearer-token', 'us-west-2');

$message = $client->messages->create(
    maxTokens: 1024,
    messages: [
        ['role' => 'user', 'content' => 'Suggest a name for a bakery.']
    ],
    model: 'us.anthropic.claude-opus-4-6-v1',
);
echo $message->content[0]->text;
```

This example targets Claude Opus 4.6. Models numbered 4.6 or lower don't support API version `2026-10-21` on Bedrock, which the latest SDK sends by default, so pin an earlier SDK version to avoid a possible 400 error.